**Briefing for administrators: Claude Code 2.1.212, 2.1.214 and 2.1.216**

Four changes in these Claude Code releases affect login enforcement, telemetry, permission prompts and sandboxing.

**Login enforcement.** The Enterprise setting `forceLoginMethod` had been enforced only for terminal logins. Version 2.1.212 extended enforcement to VS Code extension, SDK, `setup-token` and `install-github-app` logins.

**Telemetry.** Version 2.1.214 added three attributes to OpenTelemetry log events: `message.uuid`, `client_request_id` and `tool_source`. Their stated purpose is message-level correlation and tool provenance. OpenTelemetry content attributes have a 60 KB truncation limit, and the same release added `CLAUDE_CODE_OTEL_CONTENT_MAX_LENGTH` to configure it.

**Permission prompts.** Two kinds of command lost their free pass in 2.1.214. `docker` commands carrying daemon-redirect flags had run without a prompt and began to raise one. The flags are `--url`, `--connection`, `--identity` and Podman's remote mode, and the rule also covers the Podman `docker` shim. Separately, `file` commands using `-m`/`--magic-file` or `-f`/`--files-from` had been auto-allowed as read-only and began to require permission.

**Sandboxing.** Version 2.1.216 added the setting `sandbox.filesystem.disabled`. It skips filesystem isolation while keeping network egress control, so the filesystem half of the sandbox can be dropped while control over outbound traffic stays in place.

Administrators reviewing an upgrade across these versions can expect the login and permission changes to tighten behavior, while the telemetry variable and the sandbox setting are options to configure.